To make logs easier to trace, a JavaScript developer stamps each request from a pizza-ordering bot at the top of its system prompt. The long menu below is now billed in full on every call.

```js
const system = `Request ${crypto.randomUUID()} at ${Date.now()}\n${menu}`;
```

Prompt caching on the Claude API is a prefix match: any changed byte invalidates everything after it. `Date.now()` changes the prefix on each request, and `crypto.randomUUID()` makes every request unique, so nothing is ever read back. In Python, `datetime.now()`, `time.time()` and `uuid4()` do the same damage, as does any request ID early in the content.

The fix keeps the system block frozen:

```js
const system = [
  { type: "text", text: menu, cache_control: { type: "ephemeral" } }
];
```

If Claude needs the time, it goes in a message after the last breakpoint. An ID that Claude never uses can be deleted from the prompt.